**Compaction and the prompt cache layers in Claude Code**

Compaction, whether started with `/compact` or automatically, replaces the message history with a summary. Each of the three request layers is affected differently. The conversation layer is invalidated because the shorter history shares no prefix with the old one. Project context (CLAUDE.md, auto memory and unscoped rules) is reloaded from disk and its cache is rebuilt, even when the files are unchanged. The system prompt layer is read from the cache if the conversation's prompt is current. If it's out of date, such as after resuming the conversation, that layer is rebuilt once.